**Are there separate Activity Feed event types for Slack workspaces in Claude Tag? I can only find ones with "agent" in the name.**

Workspaces share their events with channels, since "agent" in these names means either a Slack channel or a Slack workspace. Four events cover both:

| Event | Meaning |
| --- | --- |
| `ccr_agent_created` | The channel or workspace is set up |
| `ccr_agent_slack_binding_created` | It is set up and tied to its Slack IDs |
| `ccr_agent_updated` | One of its settings changes |
| `ccr_agent_deleted` | It is removed |

The feed records them while the Compliance API is on for your organization, for changes made in claude.ai or with the Claude Tag API (beta, Claude Enterprise organizations only).